**Remote Control reconnection and takeover in Claude Code 2.1.232**

Remote Control, the Claude Code feature that connects a running session to clients such as a phone or claude.ai/code, became more persistent in version 2.1.232. After a network blip it keeps trying to reconnect for about 30 minutes. Resuming a conversation also stopped silently taking Remote Control away from another Claude Code on the same machine that still has it. The changelog's instruction for a deliberate move is "run `/remote-control` there to move it".